**Q: I read that MCP servers should change design at around 30 tools. That's because the protocol caps the tool count, right?**

No, the ceiling isn't a hard protocol limit. The `build-mcp-server` skill's tool-design reference, in the `mcp-server-dev` plugin, attributes it to context-window economics. Every tool schema is tokens that Claude spends on every turn, not just once. By the reference's estimate, thirty tools with rich schemas can eat 3–5k tokens before the conversation even starts. That cost is the reason behind its tool-count guidance: one tool per action for 1–15 tools, an audit for mergeable near-duplicates at 15–30, and a switch to search + execute at 30+.